A game studio's tools programmer wrote a sidebar that redraws one whole checklist each time his Python agent updates its plan. On Claude Haiku 4.5 he sees separate calls that create and patch individual tasks, which the sidebar cannot parse.

Claude Code, which the Claude Agent SDK for Python works through, has two styles of task tracking. Wherever these tools are available, it provides the four Task tools: `TaskCreate`, `TaskGet`, `TaskUpdate`, and `TaskList`. Setting one environment variable makes it provide `TodoWrite` in their place, and that tool takes the to-do list as a single `todos` input:

```bash
CLAUDE_CODE_ENABLE_TASKS=0
```

The setting chooses between styles only where the tools are available. In Claude Code v2.1.268 and later, that means Claude Opus 4.7, Claude Sonnet 4.6, Claude Haiku 4.5, and earlier models by default; other models require opting in.